Governance for Claude Code is the stated purpose of one plugin in the Claude marketplace, which labels its approach with four words: Supervised, Orchestrated, Secured, Agents. Their initials form the acronym SOSA. The plugin that provides this SOSA governance is called Sosa Governor, and its marketplace page at claude.com/marketplace/plugins/sosa-governor carries an "Add to Claude" link.